**Q: Do tool calls have to wait until the reply finishes streaming? And are cache diagnostics still beta? Python SDK.**

The answer is no on both counts, and both changes came in version 1.9.0 (2026-09-28) of the Anthropic Python SDK. That release added the option to run tool calls while the reply streams. It was introduced as optional behavior.

Cache diagnostics became generally available (GA) in the same version, exposed as `diagnostics` on both `Message` and `MessageCreateParams`. Version 1.9.0 also added a new thinking type named `between_tools`.